**My manager asked whether staying on Python 3.9 is an emergency now that the `anthropic` SDK has a 1.x line. And if we do move, where might 3.9 be hiding in the repo?**

It isn't an emergency. The `anthropic` Python SDK 1.x requires Python 3.10+, so a 3.9 project can't get it, but `pip` on 3.9 just goes on resolving the last 0.x release. Nothing breaks until you move, which makes the timing your team's decision.

When you raise the floor, look wherever 3.9 is declared or tested:

- `requires-python = ">=3.9"`
- trove classifiers in the package metadata
- a `3.9` entry in the CI matrix
- tox or nox envs
- a `python:3.9` base image

Proposing the floor bump and the CI matrix change as their own edit keeps that decision visible.